**One of our platforms rejects the `thinking-binding-controls-2026-08-01` header. What now? And I figured the rules about editing history only hit some accounts anyway.**

Wherever that header is rejected, fall back to strip-and-retry. The header enables Claude's beta thinking block-binding controls, `thinking.block_binding` and `input_transformations`. They are offered on the Claude API, Claude Platform on AWS, Amazon Bedrock and Vertex AI, and are unconfirmed on Microsoft Foundry.

Your assumption about accounts fails on four models. History-editing enforcement for thinking blocks applies to every account on Claude Opus 5.6, Claude Sonnet 5.6, Claude Fable 5.2 and Claude Mythos 5.2. If your application edits conversation history on one of those models, plan for the enforcement.